**When a request body leaves for Anthropic or its provider**

A Claude Code session's request to an Anthropic host, including a host allowed by default, arrives with its body at Anthropic or at whichever provider serves that site; `claude.com/docs` and `code.claude.com/docs` are both served by a third party. Relayed GitHub traffic also takes bodies to Anthropic. For other hosts, bodies today move straight between the host and the self-hosted Agent Proxy, and neither request nor response bodies are currently part of the proxy's checks, its request descriptions for Anthropic.